**Q: Why is Claude Code asking me to approve custom headers that came from our project settings?**

Claude Code 2.1.251 changed how `ANTHROPIC_CUSTOM_HEADERS` is handled when it comes from managed settings or project settings. It requires approval if it sets a header in one of four categories: a credential header, an org/tenant header, a routing header, or an API-behavior header. `Authorization` and `Host` are examples of headers that trigger the requirement.

Two conditions combine here. The variable has to come from managed or project settings, and it has to set a header of one of those kinds. Look at the `ANTHROPIC_CUSTOM_HEADERS` value in your project settings to see which header it sets.